Three couples toured a wedding venue on Saturday, and each asked to hear back at a different time. The venue coordinator has the dates on sticky notes and has lost notes like these before.

She can move them into GoHighLevel with `set-follow-up-reminders`, a skill in MakeBox's Claude plugin Lead Follow-Up for GoHighLevel. The skill adds follow-up reminders as tasks on GoHighLevel contacts. Each task has a clear title, a date and a time.

It is meant for someone who wants the next follow-up planned with one or more leads, or who wants no lead forgotten. Because it handles several leads, the coordinator can ask Claude to plan the next follow-up for all three couples and give the day and time each requested. The reminders then sit as tasks on the couples' own contact records.